To use dynamic filtering (Claude filtering fetched content with code), response inclusion or cache bypass with Claude on Microsoft Foundry, the deployment has to be hosted on Anthropic, since that hosting option accepts every version of the web fetch tool. An Azure-hosted deployment gets none of those three capabilities. The only web fetch version it can use is the basic one, `web_fetch_20250910`.